**Elicitation Notification types in Claude Code**

`elicitation_dialog`, `elicitation_url_dialog`, `elicitation_complete`, and `elicitation_response` are the `Notification` hook types for MCP elicitation, in which an MCP server asks you to fill in a form or open a URL.

- `elicitation_dialog`: a server opens an elicitation form and you haven't typed for about six seconds.
- `elicitation_url_dialog`: a server asks you to open a browser URL and you haven't typed for about six seconds.
- `elicitation_complete`: a server reports that a URL-mode elicitation is complete.
- `elicitation_response`: an elicitation response is sent back to the server.